**I've used bulk editors before, but I'd like my Etsy price changes to land overnight instead of while I'm working. Does the Claude plugin handle timing, and can I back out of a plan?**

Timing is the job of schedule-bulk-edit, a skill in the Bulk Edit Listings for Etsy plugin from the Claude marketplace. It schedules price, tag or attribute changes for many Etsy listings to go live at a day and time you choose, and wanting a bulk change later or overnight is exactly the case it is meant for. The same skill can show what is planned and cancel it, which covers backing out.